The skeleton of Anthropic's main warehouse skill for Claude, published in June 2026, replaces internal specifics with bracketed placeholders and isn't meant to be copied verbatim. It opens with frontmatter holding `name`, `version` and `description`. The description uses an IF/THEN pattern followed by an exclusion:

```
---
name: [warehouse-skill]
version: [x.y.z]
description: "IF the user asks to query [the company]'s data warehouse for any
  [list of business domains] question — THEN invoke this skill. DO NOT invoke
  for [adjacent engineering tasks] or questions with no data-warehouse component."
---
```